Simpler numbers, shorter text or fewer steps do not by themselves make an acceptable below-level version of a math lesson. The support has to carry students up to the grade-level task and has to rest on a prerequisite that is named. One way is to bring out a concept from an earlier standard with a visual model and then have students use that same representation on the grade-level problem. Anthropic's `k12-lesson-differentiation` skill gives Claude this instruction as rule R3, teach-up via named prerequisite.